**Q: My parser treats the issuer URL as mandatory on both LTI platform events. It worked for creates, but is that safe for updates?**

No, loosen it for updates. In the Claude Compliance API feed (`GET /v1/compliance/activities`), the two activities that record Anthropic staff creating or updating an LTI platform integration differ on this field:

| Field | `lti_platform_created` | `lti_platform_updated` |
|---|---|---|
| `lti_platform_id` (UUID of the LTI platform) | required string | required string |
| `lti_platform_issuer` (platform issuer URL) | required string | optional string or null |

An update activity can leave out `lti_platform_issuer` or set it to null. Since `lti_platform_id` is always present on both, use it to tie an update back to the platform's creation activity.